"Proposed changes", the fourth part of a Claude API cost-optimization report from `/claude-api cost-optimize`, numbers its diffs by the sequence in which they get applied. Free wins, meaning levers such as prompt caching or batch processing that cut spend without lowering output quality, take the lowest numbers. Diffs for effort and budgets follow them. Any change of model comes at the end of the list.